**Does an older Claude Enterprise reporting job need an emergency rewrite?**

During a dependency review at a hotel group, a platform engineer notices that the nightly job feeding the finance warehouse calls Claude endpoints marked "legacy." She wonders whether to pull two developers off other work to replace it.

The job uses the Claude Enterprise Analytics API report endpoints under `/v1/organizations/analytics/`: `usage_report`, `cost_report`, `user_usage_report` and `user_cost_report`. All four are legacy, and all four remain supported, so the job can keep calling them.

Their newer counterparts belong to the Usage and Cost Analytics API:

* `GET /v1/organizations/analytics/usage` reports token counts and request counts.
* `GET /v1/organizations/analytics/cost` reports cost in USD.

That API is in beta, and every request to it needs the header `anthropic-beta: analytics-usage-cost-2026-08-24`. The engineer can schedule the move for when the hotel group wants something the newer endpoints add, such as grouping by `actor` alongside other dimensions.